A laundromat chain's server gets called back each time its recurring machine-fault agent is triggered. To learn what happened, the handler lists recent attempts and assumes the newest one is the match, which can pick the wrong entry when two fire close together.

In Claude Managed Agents (beta), the callback already names the right record. A `deployment_run.*` webhook event carries the run ID in `data.deployment_run_id`. A deployment run is the `drun_` record written for each trigger attempt of a scheduled deployment, and GetDeploymentRun retrieves a single one by that ID:

```
GET /v1/deployment_runs/{deployment_run_id}
anthropic-beta: managed-agents-2026-04-01
```

The handler reads `data.deployment_run_id`, puts it in the path, and receives the record with either the created `session_id` or an `error.type`. In the SDKs, the call is `client.beta.deployment_runs.retrieve` (Python) or `client.beta.deploymentRuns.retrieve` (TypeScript).